A team running a recipe-planning app wants a second model to step in automatically when the first one declines a request, and they need to know whether their setup qualifies before planning the work. Server-side fallback on Claude Platform fits this goal: when the requested model refuses, the API hands the request to a fallback model.

The feature is in beta, and requests turn it on with the beta header `server-side-fallback-2026-07-01`. It is offered in beta on two platforms, the Claude API and Claude Models on Google Cloud (Anthropic managed).

The team should check its model against the supported list:

- claude-fable-5-2
- claude-mythos-5-2
- claude-fable-5-1
- claude-mythos-5-1
- claude-fable-5
- claude-opus-5-6
- claude-opus-5-5
- claude-opus-5
- claude-sonnet-5-6
- claude-sonnet-5-5

If the app calls claude-sonnet-5-5 through the Claude API, for example, both the model and the platform qualify.